**`model` on `beta:agents create`: set it in one place**

`model` is an object field on the `ant` CLI's beta command `beta:agents create`, and object fields should come from a single input. Put it in the stdin body or in flags, never in both. When both supply an object, the side that wins can depend on the `ant` version. Here `model` comes only from the flag, and the body carries other fields:

```sh
ant beta:agents create --model '{id: claude-sonnet-5-6}' <<'YAML'
name: Review Agent
YAML
```